**Q: How does Claude change one line of a file without rewriting the whole thing?**

With the Claude API's text editor tool (`str_replace_based_edit_tool`), Claude uses the `str_replace` command, which is meant for precise edits. It swaps a specific string in a file for a new one. The command takes four parameters: `command`, set to `str_replace`; `path`, the file being modified; `old_str`, the text to be replaced; and `new_str`, the text that takes its place. This `input` from a `tool_use` block adds a colon to a loop header:

```json
{
  "command": "str_replace",
  "path": "primes.py",
  "old_str": "for num in range(2, limit + 1)",
  "new_str": "for num in range(2, limit + 1):"
}
```

Your application extracts those values, performs the replacement in the file, and returns the result to Claude.